"Is your app still tied to my Claude account?" a patron emails the developer of a library reading-challenge app, whose own records don't say.

The Claude Console can answer this for apps that use signing in with Claude (beta), where the tie is called a sign-in connection. The developer needs the Admin role and opens the app from the OAuth apps page, `https://platform.claude.com/customers/oauth-apps`. The **Overview** tab has a **Linked customers** section listing active connections of every type, but the row for a sign-in connection doesn't name the user, so scanning for the patron's name won't work. The lookup takes two steps: get the patron's **Connection ID** from the **User events** tab, which covers sign-ins from the last 28 days, then look for that ID under **Linked customers**. A matching row means the connection is active.